The provisioning script for a dog-walking schedule messenger on Azure Kubernetes Service (AKS) saves one identifier from its Azure identity and pastes it into both Kubernetes and the Claude Console.

Workload Identity Federation (WIF) with Entra Workload Identity needs two separate values from a user-assigned managed identity:

```bash
az identity create \
  --resource-group <RESOURCE_GROUP> \
  --name claude-inference-identity \
  --location <LOCATION>

IDENTITY_CLIENT_ID=$(az identity show \
  --resource-group <RESOURCE_GROUP> \
  --name claude-inference-identity \
  --query clientId -o tsv)

IDENTITY_OBJECT_ID=$(az identity show \
  --resource-group <RESOURCE_GROUP> \
  --name claude-inference-identity \
  --query principalId -o tsv)
```

The `clientId` belongs on the Kubernetes side. It fills the service account's `azure.workload.identity/client-id` annotation, and a webhook injects it into the pod as `AZURE_CLIENT_ID`. The `principalId`, also called the Object ID, belongs on the Anthropic side. It appears as the `oid` claim in the Entra token, which the federation rule (the claim match that permits a Claude API token exchange) checks.